**`read_skill`**

`read_skill` is the single skill-loading tool that a host application exposes to the model in the illustrative sketch of SEP-2640 (Model Context Protocol Skills Extension, created 2026-04-23). It requires two strings, `server` and `uri`:

```json
{
  "name": "read_skill",
  "description": "Load a skill's SKILL.md into context.",
  "inputSchema": {
    "type": "object",
    "properties": {
      "server": {
        "type": "string",
        "description": "Name of the connected MCP server"
      },
      "uri": { "type": "string", "description": "The skill's SKILL.md URI" }
    },
    "required": ["server", "uri"]
  }
}
```

Within this sketch it is the only route that activates a skill. Calling the host's general `read_resource` tool on the same `SKILL.md` URI returns the content without loading the skill.